**Questions and answers: what Claude Code telemetry shows about the work people do**

*What does Claude Code report once OpenTelemetry is enabled?*
On developer machines and cloud workstations alike, it can export sessions, active time, lines of code, commits, pull requests (PRs), tokens and cost. These can be viewed by user, team and model. Anthropic's October 27, 2026 article on Claude Code on Google Cloud added that the most recent releases also break usage down by skill, plugin, agent and MCP server, so a company can see which of its internal skills and plugins get adopted.

*Are user prompts part of that export?*
Not automatically. Prompts may contain sensitive content, so an organization must specifically opt in before they are logged.

*Why would an organization opt in?*
Anthropic says prompt logs help show everything users are trying to build, including work that never becomes a PR. An SRE might troubleshoot an incident with Claude Code, or a sales engineer might generate sample data for a live demo. Both sessions speed up a team's workflow and leave no PR behind.

*Has use outside engineering been reported?*
Yes. The article said that non-engineers at Shopify were building internal tools in minutes instead of days, while the company's engineers also built faster.

*What results were reported for engineering teams?*
Two customers were cited with numbers. Fifth Dimension's engineers all used Claude Code on Google Cloud and together were writing more than 300,000 lines of code a month at a 98% acceptance rate. A Delivery Hero team overhauled a design system spanning 100 UI components, and according to the article, Claude Code finished in minutes what would normally have taken an engineer a week.